A product manager, Kwame, has two tickets ready on a board that hands work to an AI agent. The first, a performance job, is still running, and he assumes the second has to queue behind it. He asks the developer whether they need to wait.

They do not, because the board is built on Claude Managed Agents, where sessions can run in parallel. A session is an individual run that the application starts, and Claude works inside an isolated container for it. When Kwame drags the second ticket into the "in progress" column while the first is still going, the back end creates another session. The result is two sessions in two containers, working on two separate tasks at the same time.